**Do cloud customers get an extra month of Claude Opus 4.5?**

*I heard the clouds were given until February 22, 2027. We use Claude Platform on AWS, so I've relaxed our schedule.*

Tighten it again. The November 23, 2026 notice gave Claude Platform on AWS a retirement date of January 22, 2027, the same as the Claude API and Claude Models on Google Cloud (Anthropic managed).

Among the platforms that Anthropic operates, only Microsoft Foundry had an exception, and it was conditional. Azure subscriptions that sent requests to Claude Opus 4.5 before January 22, 2027 got until February 22, 2027. All other Azure subscriptions kept January 22, 2027. Partner-operated platforms, meaning Amazon Bedrock and Claude Models on Google Cloud (Google managed), set their own dates.